The standalone Claude Science app leaves a user's earlier work on the computer or device where the app was used. In its December 2, 2026 changelog entry about moving Claude Science (beta) into Claude, Anthropic said that chats, projects, and artifacts from the standalone app do not move into Claude on their own.